Aiko has created a memory store for a recipe app and holds its ID in her Go program. Next she wants to add single notes to it, see what is inside, and fix or drop one note at a time. She isn't sure which ID goes where.

Individual entries, called memories, are handled in the Anthropic Go SDK by the beta sub-service `client.Beta.MemoryStores.Memories`, which has `New`, `Get`, `Update`, `List` and `Delete`. `New` sends POST `/v1/memory_stores/{memory_store_id}/memories` and `List` sends GET on the same path, and both take the `memoryStoreID`. `Get`, `Update` and `Delete` take the `memoryID` plus a params struct.

```go
// newParams is an anthropic.BetaMemoryStoreMemoryNewParams
mem, err := client.Beta.MemoryStores.Memories.New(ctx, memoryStoreID, newParams)

// getParams is an anthropic.BetaMemoryStoreMemoryGetParams
same, err := client.Beta.MemoryStores.Memories.Get(ctx, memoryID, getParams)
```